**For a small dashboard widget I only need to show a handful of batch IDs, not our entire history. What's the Python way?**

Work directly with the data of the returned page. In the Anthropic Python SDK, the result of a list call exposes that page's items as `.data` and the next page cursor as `.last_id`:

```python
first_page = client.messages.batches.list(limit=20)

for batch in first_page.data:
    print(batch.id)

print(f"next page cursor: {first_page.last_id}")
```

That is the non-async form. With the async client, the first line becomes `first_page = await client.messages.batches.list(limit=20)`. Looping over `first_page.data` covers just that page, whereas looping over the `list()` call itself makes the SDK fetch more pages of Message Batches automatically as needed.